# Worked example: connecting an engineering team's tools to Claude Tag

An admin is setting up Claude Tag for an engineering group that uses Sentry, Jira, Confluence and GitHub. The group works in two channels, one for on-call and one for planning.

**Matching tools to guides.** Sentry is one of three monitoring services with a connection guide, alongside Datadog and PagerDuty. For issue tracking, guides exist for Linear, Asana, and Jira and Confluence, and the last pair shares one guide, so the admin needs just two guides so far. GitHub is handled differently. It takes no credential, because Claude Tag manages it through the Claude GitHub App.

**Choosing the account.** The admin's own Jira login is already at hand, but a personal login is the wrong choice. Anyone in a channel where a connector applies can use it through Claude, which means everything the connected account can reach becomes available to every member of those channels. The admin instead creates a dedicated account for Claude, along the lines of `claude@yourcompany.example.com`, and connects that. The same rule applies to Sentry. Before adding either connector, the admin also checks where a new connector applies.

**A failure in one channel.** After setup, Claude answers Sentry questions in the on-call channel but can't reach Sentry in the planning channel. When a connection behaves this way, the probable explanation is that the connector doesn't apply to the channel that fails, or that the bundle holding it doesn't. The admin looks there first. Extending the Sentry connector to the planning channel would also open whatever its account can reach to that channel's members.